Most of the code in a hobbyist's family history app has little to do with ancestors. It spots when Claude asks for a census lookup, runs the lookup, copies identifiers across, rebuilds the message list and sends everything again.

That code is the client tool round trip of the Claude API. Claude returns `tool_use` blocks naming a function and its arguments, the application executes each one, and a further request carries the output back in `tool_result` blocks matched by `tool_use_id`.

The tool runner in the Claude SDK removes the need to write this exchange by hand. With it, the SDK runs the developer's tools and sends their results back to Claude automatically. The census lookup is still the hobbyist's own function, but passing calls and results back and forth becomes the SDK's job. Hand-coding the round trip stays available as well.